**Need a clickable mockup that uses our company colors and fonts. Which Claude artifact type?**

Use Claude Design. Claude offers several named kinds of artifacts for common work, and Claude Design is the one best for a design or a clickable prototype in your brand's colors and type. That covers both parts of your request: the mockup that people can click through and the branded look. It differs from a custom artifact, which is an interactive page such as a tracker or intake form that Claude builds from scratch when the work fits none of the named kinds. You can name Claude Design in your request, or describe the prototype and let Claude select what fits.